The connector priority matrix is a table in the `smb-onboard` checklist of Anthropic's Small Business plugin. It maps the owner's stated primary headache to the two categories of tool to link first and to a prove-value recipe, the first real run that shows the plugin's worth. The plugin never recommends a vendor inside a category, a rule that points to its `shared/connector-neutrality.md` file. It asks what the owner already uses and connects that.